A toolset entry that points to a removed server makes a session create request invalid in Claude Managed Agents (beta). This happens when a request clears the agent's MCP servers for one session but inherits tools that include an `mcp_toolset` referencing one of those servers, and the result is a 400 error. Two changes have to travel together in the `agent_with_overrides` object. First, override `tools` with a list free of those `mcp_toolset` entries. Then the `mcp_servers` field can be set to `null` or an empty array.